**Shell commands setting in Claude for Government**

**Shell commands** is an Integrations setting on the Claude for Government **Config** page that lets Claude run shell commands during tasks. It applies to Claude Desktop and Claude Code and is on by default. Turning it off also turns off two other features: **Advanced file analysis in Chat**, which lets Claude run code in a sandbox for data analysis, and **Terminal panel tools**, which let Claude run commands in the Code tab's Terminal panel.